A developer building a live support chat considers adding a second AI agent to critique every reply until it is polished. Anthropic's article "Common workflow patterns for AI agents—and when to use them" (March 5, 2026) advises against this evaluator-optimizer workflow, a generate-evaluate-refine loop, for real-time applications that require immediate responses. It lists other cases to avoid as well. One is when first-attempt quality already meets the need, since extra iterations only burn tokens. Others are simple routine tasks like basic classification, evaluation criteria too subjective for an AI evaluator to apply consistently, and situations where resource constraints outweigh quality improvements. Where deterministic tools exist, such as linters for code style, Anthropic says to use those instead. The chat developer should skip the loop, and a colleague checking code style should reach for a linter.